`name` and the property names inside `input_schema` follow separate rules on a Claude Managed Agents (beta) custom tool. The tool's `name` is 1–128 characters made of letters, digits, underscores, and hyphens. A property name uses the same characters plus dots, and is held to 1–64 characters. The declaration below satisfies both rules, with a dot appearing only in the property name:

```json
{
  "type": "custom",
  "name": "get-shipment_status",
  "description": "Look up a shipment by its ID.",
  "input_schema": {
    "type": "object",
    "properties": {
      "shipment.id": { "type": "string", "description": "The shipment ID" }
    },
    "required": ["shipment.id"]
  }
}
```